A change can reach a merge with no person taking any action when two conditions meet: the repository uses GitHub auto-merge or a merge queue, and its approval policy doesn't require approval from a person. The policy in question is the file written for Claude Approvals, the Claude Ship agent (public beta, Team and Enterprise plans) that checks pull requests and reports who still has to approve. Teams that merge automatically should check whether their policy asks for a human approver.